# How to Get SharedArrayBuffer for a Zoom Web App on GitHub Pages

The Zoom Meeting SDK Web needs SharedArrayBuffer, a JavaScript shared-memory API, for HD features such as 720p video sending. Servers usually unlock it by sending the COOP and COEP headers (`Cross-Origin-Opener-Policy` and `Cross-Origin-Embedder-Policy`), which make a page cross-origin isolated. GitHub Pages has no support for custom headers, so the SharedArrayBuffer guide in the Zoom plugin for Claude (partner-built, in anthropics/knowledge-work-plugins) relies on a service worker for that host.

**Step 1: Install the service worker.** Download `coi-serviceworker.js` from the gzuidhof/coi-serviceworker repository on GitHub and place the file in your repository root.

**Step 2: Load it first.** Add this tag to your HTML before other scripts:

```html
<script src="coi-serviceworker.js"></script>
```

**Step 3: Add checks before initializing the Zoom SDK.** The guide's general-purpose checks log a warning about limited HD features and server headers when SharedArrayBuffer is missing, and a separate warning when the page lacks isolation:

```javascript
if (typeof SharedArrayBuffer !== 'function') {
  console.warn('SharedArrayBuffer not available. HD features will be limited.');
  console.warn('Enable COOP/COEP headers on your server.');
}

if (!window.crossOriginIsolated) {
  console.warn('Page is not cross-origin isolated.');
}
```

**Step 4: Troubleshoot if the service worker isn't working.** According to the guide, the cause is a service worker that was not registered or is not at the root. Confirm that `coi-serviceworker.js` sits in the root directory, open DevTools > Application > Service Workers to see whether it is registered, and try a hard refresh with Ctrl+Shift+R.